# Troubleshooting: a Claude Code hook's output is ignored or cut short

Claude Code hooks are handlers that run at lifecycle events, and a command hook can reply by printing a JSON object to stdout. Two symptoms account for many surprises.

## Symptom: the JSON has no effect

**Check stdout for stray text.** The JSON object has to be the only thing the hook prints there. When the hook isn't async (that is, it doesn't run in the background), any additional text stops Claude Code from reading the object as JSON. The culprit may be outside your script: a shell profile that echoes a line at startup is enough. Find the extra line and silence it.

**Check how the hook signals.** Pick one approach for each hook. Either rely on exit codes only, or exit 0 and print JSON.

## Symptom: a file path and a fragment appear instead of the full text

The string went over the 10,000-character cap. That cap covers plain stdout and the `additionalContext`, `systemMessage`, and `initialUserMessage` strings. Past the cap, Claude Code writes the output to a file in the session directory and substitutes the file's path plus a preview of at most the first 2,000 characters. `PreCompact` stdout is the exception to this treatment.

To work out which string overflowed, measure the way Claude Code does:

* Every JSON field is counted separately.
* Plain stdout is counted as one whole.
* Strings from several hooks on the same event are not added together.

**Fix:** shorten the string. Claude Code doesn't prompt Claude to open the saved file, so text that Claude must always see needs to fit inside 10,000 characters.